# Design note: what our tagging service's Admin API key can reach

**Context.** We are building a service that sets project tags, meaning tag key and value pairs on Claude projects, through the Claude Admin API. The project tag endpoints are in beta under the header `ce-project-tags-2026-10-09`. This note lists how the service's access differs from that of a person in claude.ai.

**Reach.** A person needs edit access to a project before setting its tags in claude.ai. An Admin API key with the project tag scopes has no such condition: it reads and sets tags on projects throughout its organization, including private ones. The exception is projects that return a `404` error. The service must therefore decide for itself which projects to touch.

**Visibility.** Limiting the key to `write:project_tags` doesn't hide tags from it. The response to any request that sets or removes tags contains every tag on that project.

**Required keys.** Our organization requires some tag keys on newly created projects. In claude.ai such a value can be changed but never removed. The Admin API key can remove it, and the API gives no signal about which keys are required. We will keep our own list of keys that the service must not clear.

**Record of changes.** Every request that changes something adds one activity to the Compliance API Activity Feed:

| Change | Activity `type` |
| --- | --- |
| Setting or removing tags on a project | `claude_project_tags_updated` |
| Adding a value to a tag key's list | `claude_project_tag_key_values_updated` |

The feed has a possible gap. When a request returns a `503` error but the change did go through, the activity might be missing. The service will log those requests itself.